An unhappy customer or an unread deadline in the owner's inbox is meant to reach the Watch List of Anthropic's business-pulse skill, in the Small Business plugin. Mail from the last 7 days that mentions words such as "refund," "cancel," "complaint," "escalation" or "urgent" counts as a customer escalation. Messages matching `is:unread` together with words like "ASAP," "today" or "deadline" count as time-sensitive requests, and the last 7 days of `is:important OR is:starred` supply the urgent threads. Each of these queries goes to Gmail or Microsoft 365 through the `search_threads` tool.